**Signing in to Claude Code in a dev container**

The `claude` command starts sign-in once a dev container (the project's isolated Docker environment) has been rebuilt with Claude Code installed. Open a terminal in the container, run it, and follow the authentication prompt.

```
claude
```

What the prompt shows depends on your provider. With Anthropic, you sign in through a browser using a Claude account or an Anthropic Console account. With Amazon Bedrock, Google Cloud's Agent Platform or Microsoft Foundry, Claude Code uses your cloud provider credentials.